When a board acts by written consent in lieu of a meeting, the drafting involves a precedent search, confirmation of state law and a scope warning for major one-off actions. The board-minutes skill in Anthropic's corporate-legal plugin directs that work to a separate skill that handles all three, invoked with this command:

```
/corporate-legal:written-consent
```